**Glossary: tools and measures in League's Claude-based engineering**

These entries explain terms from Anthropic's Claude Enterprise case study on League, a healthcare company that builds digital health experiences.

**AI-authored code share.** This is the portion of League's code written by AI, which the company tracks on its engineering metrics platform. The case study says it climbed from roughly 70% to 98% during the four months following the Accelatron, League's 48-hour backlog-to-production event in March.

**Claude Fable 5.** Jordan Christensen, League's SVP of Data and AI Engineering, began using this Claude model on the day it came out. He said he "was unlocked even further" and that it was changing the way he worked.

**Lead agent.** Within Swarm, the lead agent divides a large build into pieces and spawns the team of agents that carries them out in parallel.

**Pull request throughput.** The case study reports that League's engineers merged roughly two to three times as many pull requests each week as they did before the Claude rollout.

**Pull request triage bot.** A principal engineer at League built this Claude-based bot so that code review would not become the bottleneck. Every pull request passes through it, and it triages each one by the scale of the change and the risk.

**Swarm.** League's engineers turn to this internal orchestration tool for larger builds. Its autonomous coding sessions run overnight, and an engineer reviews the work the next morning. The case study describes Swarm's foundation in two ways, naming Claude Code in one passage and the Claude Platform in another.